**MCP Inspector authorization**

Authorization in the MCP Inspector, the reference tool for testing and debugging Model Context Protocol (MCP) servers, covers the OAuth flow from end to end. That coverage includes mid-session re-authorization and loopback callbacks. The web, CLI, and TUI (terminal UI) clients share one core and therefore the same OAuth state on disk. OAuth tokens and client secrets go to the OS keychain when there is one; otherwise they are saved to `~/.mcp-inspector/secrets.json`, unencrypted unless a key is supplied.